**Q: Our handler logs `access_denied` as "user declined Linked billing". Is that a safe reading?**

It's too narrow. In the Linked billing approval flow (a beta feature of Claude Platform OAuth), clicking **Cancel** does produce it: no connection is made, and your app receives `access_denied` when the browser comes back. The same error also arrives when the person has no organization that they can link. That happens if they lack the Admin or Billing role in every Claude organization that's eligible to link, so the page has nothing to offer, and they go back to your app. The error has other causes as well. Word your log line and your on-screen message so that they don't assume a refusal, and mention the role requirement.